A contractor who inherited a hotel group's chat bot project searches Zoom's official sample code for the product name that he saw in the documentation, and the names that he finds don't line up. The virtual-agent skill of the Zoom plugin, a partner-built Claude plugin in anthropics/knowledge-work-plugins, warns about this mismatch under the heading "Version Drift Notes".

According to the skill, the documentation now uses "Virtual Agent" naming, while official sample repositories still contain older naming. It gives two of the older names:

```text
virtual-assistant
liveSDK
```

The skill cautions that this older naming can mislead both search and code mapping, which is the work of matching documented concepts to code in the samples. When he looks through the sample repositories for Zoom Virtual Agent, the contractor should search for `virtual-assistant` and `liveSDK` as well as the current name.